**Effects of changing the custom conversation retention period**

The custom conversation retention period, which a Claude Enterprise organization sets in claude.ai, acts on the Compliance API's local session endpoints in two ways when it changes. Those endpoints serve sessions run on users' machines. First, they stop returning activity older than the current period as soon as the setting changes. Second, each captured message is stored for the period that was in effect at its capture. Lengthening the period later therefore does not restore content that has already expired.